Sessions on Claude Code self-hosted runners need their hosts allowed, and a host that asks for a sign-in also needs a credential. With the self-hosted Agent Proxy, which is in public beta, both come from Claude Tag bundles that apply to those runners' sessions. Saving a bundle takes an Owner or a Claude Tag admin. The **Bundles** tab shows up once Claude Tag has been set up and turned on, so do that before setting up the proxy.